**Test plan: Compliance API smoke tests while the parent organization's API is off**

*System under test.* An activity reader for a Claude Console organization that is linked under a Claude Enterprise parent and has accepted the Enterprise Frontier Safeguards (EFS) and Enterprise Data Controls terms. The parent's Compliance API is off.

*Credential.* Use a Console Admin API key created after the terms were accepted. A run with an older key is invalid, since it can fail with "Insufficient scope: Activity Feed" or "Key not restricted to the organization".

| Test | Action | Expected result |
| --- | --- | --- |
| 1 | Open `platform.claude.com/data-controls/compliance` | The **Compliance API** toggle is locked on |
| 2 | Call the Admin API's Get Compliance Settings endpoint with the new key | `state.type` is `enabled` |
| 3 | Call `GET /v1/compliance/activities` with the new key | Activity for this organization only |
| 4 | Call a Compliance API endpoint for groups or projects with the new key | 403 |
| 5 | Repeat test 4 with a key that holds the right scopes | 400 "Compliance API not enabled" |
| 6 | Have a member sign in, then query the Activity Feed | No sign-in activity |

*Notes.* Test 3 shows no sibling organizations because the new key is restricted to ours. In test 4, the 403 arises because a Console Admin API key can't carry the scopes for endpoints such as users, groups, roles, chats, files and projects. Test 6 passes on an absence: sign-ins and group changes belong to the parent and aren't recorded while its Compliance API is off.

*When to revise.* The expectations for tests 5 and 6 assume the parent's API is off. Once the parent turns it on, activity recording starts for every linked organization.